Some trials put people at risk who are not enrolled in them: household or intimate contacts, communities, study clinicians, pharmacists or interventionists. Others have a population or design that makes it mandatory to report certain events, for example suspected child abuse or substance abuse. In either case the protocol's treatment of adverse events should be adapted to the circumstance, according to Section 8.3 of the NIH/FDA clinical protocol template that comes with the clinical-trial-protocol skill in Anthropic's anthropics/healthcare GitHub repository.